**I assumed cma-dispatcher manages my warm pool, so I was about to grant it create, update and delete on `sandboxwarmpools`. Is that right?**

No, that is more than it needs. When cma-dispatcher runs on the claim path (`-claim-mode sandbox_claim`), its namespaced Role requires exactly one verb on `sandboxwarmpools` in the `extensions.agents.x-k8s.io` API group: `get`.

cma-dispatcher assigns each session of a CMA environment a sandbox pod through Kubernetes Agent Sandbox. On the claim path it creates a SandboxClaim that names the pool in `spec.warmPoolRef`, and session pods come from that pool's template. The write verbs in this API group go on `sandboxclaims`. If you run `-claim-mode direct`, no warm pool is used and the dispatcher needs no warm-pool access.